**Can Cyera tell us which agents are running in our organization, including ones nobody signed off on?**

Cyera's Claude Marketplace listing says it can. Under "Eliminate the Visibility Blindspot," Cyera describes establishing a continuous, real-time inventory of all sanctioned and shadow agents. Sanctioned agents are the approved ones, and shadow agents are those outside that approval, so the inventory is meant to include both groups. It also goes beyond a list of names: the listing says Cyera maps the agents' dependencies, their tools and their data connections.